The learning-output-style plugin's README lists three ways of managing changes. Disabling the plugin keeps the code installed on the device. Uninstalling it removes the code from the device. Updating it means creating a local copy of the plugin to personalize it. For that last option, Anthropic's README offers a hint: ask Claude to read https://docs.claude.com/en/docs/claude-code/plugins.md and set it up.